**Worked example: reading commit-push-pr for a change made on main**

Suppose a developer has edited two files while on the main branch, staged one of them and left the other unstaged. This example follows what the Claude Code command file `.claude/commands/commit-push-pr.md`, from the anthropics/claude-code GitHub repository, asks Claude to do in that situation.

The command's "Context" section describes the repository through three shell commands, each marked by an exclamation mark placed before the command in backticks. The line with !`git status` gives the current git status. The line with !`git diff HEAD` covers staged and unstaged changes alike, so both edits fall within it. The line with !`git branch --show-current` names the current branch, which here is main.

Four steps follow, all based on those changes:

1. Because the branch is main, Claude is asked to create a new branch. On any other branch this condition would not be met.
2. Claude makes a single commit with an appropriate message.
3. The branch is pushed to origin.
4. A pull request is created with `gh pr create`.

The patterns in the `allowed-tools` field of the file's frontmatter line up with this work: `Bash(git checkout --branch:*)`, `Bash(git add:*)`, `Bash(git status:*)`, `Bash(git push:*)`, `Bash(git commit:*)` and `Bash(gh pr create:*)`, six in total.

One further instruction shapes the answer. Claude is told that it can call several tools in one response and that all four steps must go out in a single message. Other tools, other actions and any text besides those tool calls are ruled out.